# How to Make a First Zoom REST API Call

These steps follow `build-zoom-rest-api-app`, the REST reference skill in the partner-built Zoom plugin (anthropics/knowledge-work-plugins).

**1. Gather the four prerequisites.** You need a Zoom account, an app registered on the Zoom App Marketplace, OAuth credentials of either the Server-to-Server or the User kind, and the scopes that your target endpoints require. A Free tier account has API access, with lower rate limits.

**2. Avoid the JWT app type.** The Marketplace "JWT" app type for REST API access is deprecated, and the skill says to migrate to Server-to-Server OAuth, which obtains a token from an account ID, a client ID and a client secret:

```javascript
// OLD (JWT app type - DEPRECATED)
const token = jwt.sign({ iss: apiKey, exp: expiry }, apiSecret);

// NEW (Server-to-Server OAuth)
const token = await getServerToServerToken(accountId, clientId, clientSecret);
```

JWT token signatures used in the Zoom Video SDK are unaffected by this deprecation.

**3. Identify the user as your app type requires.** The keyword `me` can take the place of a `userId`, but only for some apps:

- A Server-to-Server OAuth app must not use `me`; it supplies the actual `userId` or email.
- A user-level OAuth app must use `me`, and gets an invalid token error if it uses a `userId`.
- An account-level OAuth app may use either form.

**4. Send the request to the base URL.** The global default is `https://api.zoom.us/v2`. This call lists active users:

```bash
curl "https://api.zoom.us/v2/users?page_size=300&status=active" \
  -H "Authorization: Bearer ACCESS_TOKEN"
```